**Reset schedule for Claude apps gateway spend caps**

Spend caps on a Claude apps gateway reset at 00:00 UTC. A `daily` cap resets at that time each day, a `weekly` cap resets on Monday, and a `monthly` cap resets on the first of the month. A reset unblocks a developer who went over a cap above $0, but it does not lift a `"0"` cap, which blocks every request.